**If Claude Code clones my repo and pushes branches from a cloud machine, my GitHub credentials must be stored on that machine, right?**

No. In Claude Code cloud sessions, which run on an isolated virtual machine created for each task, GitHub authentication is managed through a secure proxy. Because of that arrangement, your credentials never exist directly in the environment where Claude is working. The session can still have your repository cloned into it and push finished changes to a new branch, with the proxy handling authentication. Protected credential handling is one of the virtual machine's security controls, along with restricted network access.